**Why a running batch shows `None` for some fields**

Retrieving a batch that is still being processed returns no end time and no results address. The Claude Cookbook's October 8, 2024 tutorial on the Message Batches API printed `None` for both on every poll where `processing_status` was `'in_progress'`. After the status switched to `'ended'`, the same batch showed a timestamp and a URL. The two fields that behave this way on the object returned by the Anthropic Python SDK's beta `retrieve` method are `ended_at` and `results_url`.

```python
import anthropic

client = anthropic.Anthropic()

# batch_id is the ID returned when the batch was created
batch = client.beta.messages.batches.retrieve(batch_id)
if batch.processing_status == "ended":
    print(batch.ended_at, batch.results_url)
```